Years of CSS have taught Gabriel to write sizes as strings like `'22px'`. Now he wants roomier lines in his conversations in the Claude Desktop app's Code tab and isn't sure what form the values take.

In a Claude Code mod, a plugin that passes a message `style` object to `$.theme.set`, sizes are plain numbers of points:

```javascript
const style = {
  Text: { fontSize: 15, lineHeight: 22 },
}
```

For the format and range of every value, Gabriel looks at `ThemeStyle` in the types for his build of Claude Code. If the call is rejected, the error may name the property, as in `style.Text.fontSize is a number of points, 11 to 28`, and he changes that value. Message styles need Claude Code v2.1.329 or later and show only in the Desktop app's Code tab.